`docker compose up -d --wait postgres` starts the database during a Docker Compose restore of self-hosted Claude Managed Agents, as the last of the steps that leave only the database running. Before it, run `docker compose down` in the Compose directory where you last started the stack; after a failed redeploy, that is the old directory. Then go to the old release's Compose directory, start `postgres` from there, and stay in it for the rest of the restore.